A support lead at a bicycle rental company has three hundred tickets from the summer season. His director wants to know which complaints deserve a place on next year's roadmap, and he wonders whether tickets are the right kind of material for a research tool at all.

They are, for the synthesize-research skill in the product-management plugin of Anthropic's anthropics/knowledge-work-plugins repository. Its description names three occasions for using it. The first is having a pile of interview notes, survey responses or support tickets to make sense of. The second is needing to extract themes and rank findings by frequency and impact. The third is wanting to turn raw feedback into roadmap recommendations. His situation touches all three, and he starts the skill by typing `/synthesize-research` followed by his research topic or question.